The default `permission_policy` in Claude Managed Agents depends on the kind of tool. A permission policy decides whether calls run automatically, wait for approval, or are evaluated by the server. The agent toolset (`agent_toolset_20260401`, the built-in tools) and custom tools (those your application runs) start on `always_allow`. An `mcp_toolset` starts on `always_ask`. Neither toolset kind begins on `auto`, so it must be written out:

```json
{ "type": "agent_toolset_20260401", "default_config": { "permission_policy": { "type": "auto" } } }
```